**Q: Surely the two "top 25" Zoom Rooms dashboard endpoints each have a dedicated scope?**

No, each shares a scope with another endpoint. In the granular OAuth scopes reference of the Zoom plugin in Anthropic's knowledge-work-plugins repository, `dashboard:read:issues_zoomroom` is listed for Get top 25 issues of Zoom Rooms and also for Get issues of Zoom Rooms. Likewise, `dashboard:read:list_zoomrooms` is listed for Get top 25 Zoom Rooms with issues and also for List Zoom Rooms. A fifth endpoint, Get Zoom Rooms details, uses `dashboard:read:zoomroom`. That makes three scope names for five Dashboards endpoints, and all three take the `:admin` or `:master` suffix, as in `dashboard:read:list_zoomrooms:master`.